**Q: Can the session token tell me which runner launched a Claude Code session in my self-hosted environment, and who set up the secret that runner used?**

Yes. Both appear in the nested levels of the `act` claim, the delegation chain in the `CLAUDE_CODE_SESSION_ACCESS_TOKEN` JWT. Below the outermost level, which is the session's creator, there are three more:

- `act.act` is the runner that spawned the session, and `act.act.sub` is `ccr:runner:<runner_id>`.
- `act.act.act` is the environment, and `act.act.act.sub` is `ccr:pool:<pool_id>`.
- `act.act.act.act` is the identity that created the environment secret the runner registered with.

The chain ends at that fourth level. Self-hosted environments are in public beta on Team and Enterprise plans.